**Q: Is the Safety Cases API generally available? And does it only work on the first-party Claude API?**

No on both counts. The Safety Cases API, which lets your tools list, read, and respond to the Safety Cases that Anthropic sends, is in beta on three platforms: the Claude API, Claude Platform on AWS, and Claude Models on Google Cloud (Anthropic managed).

It belongs to Enterprise Frontier Safeguards, which is also in beta. That offering is available under your agreement with Anthropic, such as the Internal use only terms, the Commercial Terms of Service, and the Service Specific Terms.

Credentials differ by platform, but setup begins the same way on all three: turn on the Compliance API if it's off, since the Safety Cases API is part of it.